The sample scheduled-task prompt for headcount reconciliation in Claude Cowork sets up a weekly run of `/headcount-recon`, a custom skill saved from earlier reconciliation work:

```
Set up a scheduled task for every Monday at 9am: if a new Workday export is in FY26-Close/Headcount, run /headcount-recon on that export, the FY26 plan, and the payroll register, and write the by-cost-center recon there.
```

For a folder located on your computer, the task requires that computer to be on and awake, with the Claude desktop app open.